`disableDeepLinkRegistration` is a Claude Code setting that stops Claude Code from registering the `claude-cli://` protocol handler with the operating system. That handler serves deep links, which let external tools open a Claude Code session with a pre-filled prompt. The setting is meant for environments where protocol handler registration is restricted or is managed separately.

```json
{
  "disableDeepLinkRegistration": "disable"
}
```